**Q: Claude did something odd while working on a page in Chrome, and it wasn't what I asked for. Where do I report that? And is it the same place for a login problem?**

Claude in Chrome has different routes for different kinds of issues:

- **Rating a response:** use the thumbs up or thumbs down on Claude's responses in the side panel.
- **Unexpected behavior:** report suspected prompt injection if Claude behaves unexpectedly, which fits the odd action you saw.
- **Technical issues or account problems:** contact Support. A login problem belongs here.

User feedback shapes improvements to Claude's browser capabilities and safety measures, including learning about common failure modes and types of attempted malicious attacks.